Parameter value validation in the Claude Platform Compliance API reports a failure as a 400 `invalid_request_error`. The message leads with the parameter name, adds the element's position for an array, and then states the failed constraint. Three common cases:

```text
limit: Input should be less than or equal to 1000
created_at.gte: Input should be a valid datetime or date, invalid character in year
activity_types[].0: Input is not one of the permitted values.
```

They mean a `limit` above that endpoint's own maximum, an unparseable `created_at.*` or `updated_at.*` value, and an unsupported activity type.